To run a script only when a user logs out of Claude Code, and not on every ending, filter a `SessionEnd` hook by exit reason with its matcher:

```json
{
  "hooks": {
    "SessionEnd": [
      {
        "matcher": "logout",
        "hooks": [
          { "type": "command", "command": "echo 'logged out' >> session.log" }
        ]
      }
    ]
  }
}
```

Other endings have their own values: running `/clear` gives `clear`, switching sessions with interactive `/resume` gives `resume`, exiting while the prompt input is visible gives `prompt_input_exit`, and everything else gives `other`. The hook receives the value in its `reason` input field.